A developer building a tutoring chat for language learners finds that students stay in one conversation for months, and her hand-written trimming code keeps losing lesson context. Threshold compaction in the Claude Messages API (beta, header `compact-2026-01-12`) fits here: the API summarizes older context automatically once input tokens reach a threshold.

She turns it on with one entry in `context_management.edits`, which has four parameters. The string `type` is required and must be `"compact_20260112"`. The object `trigger` decides when compaction starts. The boolean `pause_after_compaction` defaults to `false` and controls whether the API stops after the summary. The string `instructions` defaults to `null` and holds a custom summarization prompt. Only `type` is required, so this minimal Python value is valid:

```python
context_management={"edits": [{"type": "compact_20260112"}]}
```